**Letting a coordinator consult another model mid-turn**

A coordinator's primary thread in Claude Managed Agents can consult a Claude model in the middle of a turn if its roster includes that model. The chosen model ID has to be permitted as an advisor for the model that the agent itself uses, and a roster has room for only one. Within the roster it takes the name `anthropic.advisor`. In the beta Create Agent request (`POST /v1/agents`, `managed-agents-2026-04-01`), this is an entry of type `advisor` in the `agents` array of `multiagent` type `coordinator`, a type that `multiagent_20261001` is recommended over.

```json
{"type": "advisor", "model": "<advisor-model-id>"}
```